A contractor takes over a shoe store's agent project halfway through. The previous developer answered a long round of questions about the store's stack, and the contractor dreads having to reconstruct those answers.

If the project was built with commerce-builder, the Claude Code plugin from anthropics/commerce-agents, what the setup learned is already in the project. Two of its commands, `/scaffold-commerce-agent` and `/review-commerce-agent`, write what they learned to the project's `CLAUDE.md` under this heading:

```markdown
## Commerce agent decision record
```

The other two commands, `/add-commerce-flow` and `/author-commerce-evals`, read that section instead of asking again. The contractor can open `CLAUDE.md`, read the decision record to learn what the scaffold or review found, and then add the next flow or build the eval suite without sitting through the same questions.